**Lookup card: task to pre-installed tool in the Claude code execution container**

The Claude API's code execution tool runs code in a Linux-based container on x86_64 (AMD64), with Python 3.11 as its focus. This card matches common jobs to software that is already installed.

| Job | Pre-installed options |
| --- | --- |
| Tables, arrays, statistics, models | pandas, numpy, scipy, statsmodels, scikit-learn |
| Symbolic and numerical mathematics | sympy, mpmath, and `bc` in the shell |
| Charts | matplotlib, seaborn |
| PDF work | pypdf, pdfplumber, pypdfium2, pdf2image, pdfkit, tabula-py, reportlab[pycairo], Img2pdf |
| Spreadsheets | openpyxl, xlsxwriter, xlrd |
| Documents and slides | python-docx, python-pptx |
| Columnar data | pyarrow |
| Images | pillow |
| Dates and time zones | python-dateutil, pytz |
| General utilities | tqdm, joblib |
| Searching text and finding files | rg (ripgrep), fd |
| Local databases | sqlite |
| Archives | unzip, unrar, 7zip |

**Capacity check.** A library being present does not mean that every workload fits. The container offers 5 GiB of RAM, 5 GiB of workspace storage and 1 CPU. An archive that unpacks to 8 GiB exceeds the storage, and a job designed to spread across many cores has a single CPU to use.

**Gaps.** The set can't be extended during a run. Internet access is completely disabled for security, so Claude is unable to download or install additional packages. When a task calls for a library that the container lacks, rewrite it around one that is pre-installed.